**Claude Sonnet 4.6 desktop control on Amazon Bedrock?**

*A teammate told me every 4.x model has computer use in beta on Amazon Bedrock, so I picked Sonnet 4.6. Was he right?*

He wasn't. On Amazon Bedrock, which has a different list from Amazon Bedrock (bedrock-runtime), only Claude Opus 4.7 and Claude Haiku 4.5 have the computer use tool in beta. Claude Sonnet 4.6 isn't listed there.

The tool, which lets Claude take screenshots and operate a mouse and keyboard, is available outside beta through the Messages API on Amazon Bedrock for ten models: Claude Fable 5.1, Mythos 5.1, Fable 5, Mythos 5, Opus 5.5, Opus 5, Opus 4.8, Sonnet 5.5, Sonnet 5, and Haiku 5.5. Sonnet 5 or Sonnet 5.5 would keep you in the same family.